An HVAC contractor wonders whether an applicant's typos or time out of work might quietly push a strong rooftop technician down her shortlist. The hiring-screener skill in Anthropic's small-business plugin tells Claude not to score anything that the rubric, the list of criteria for the role, does not name. It gives this as an example of bad handling:

```
Candidate 12: 5 years commercial rooftop, strong diagnostics.
Note: two-year gap 2022-2024, and the resume has several typos.
```

Neither the gap nor the typos is in the rubric, yet both just moved the ranking. The skill gives three reasons for the rule: several such factors are unlawful, all of them are noise, and the owner cannot see it happening because the score looks the same either way. The good version scores only the named criteria and quotes evidence for each one.